**Worked example: a coding agent on a large codebase with context management**

Coding was one of the use cases Anthropic gave when it announced context editing and the memory tool for the Claude Developer Platform on September 29, 2025. In that announcement it called Claude Sonnet 4.5 the best model in the world for building agents. It listed processing entire codebases among the long-running jobs these features open up, next to analyzing hundreds of documents and maintaining extensive tool interaction histories.

Consider an agent built on Claude Sonnet 4.5 and asked to track down bugs in a large codebase.

1. The agent reads files and runs tests, and the results pile up in its context window.
2. It reaches a debugging insight and makes an architectural decision. Using the memory tool, a file-based system outside the context window, it creates a file recording both in a dedicated memory directory.
3. Token limits approach. Context editing, which removes stale tool calls and results, clears the old file reads and test results.
4. A later conversation begins. The memory directory is stored in the developer's infrastructure and persists across conversations, so the agent can read its file again. It can update the file or delete it, since create, read, update, and delete are all supported.

The division of labor matches Anthropic's description: context editing clears old file reads and test results, while memory preserves debugging insights and architectural decisions, so the agent works on a large codebase without losing progress.

On launch day both features were in public beta, offered natively on the Claude Developer Platform and also in Amazon Bedrock and Google Cloud's Vertex AI.